Ten seconds into a ten-minute test, Dmitri notices he passed the wrong argument to his translation MCP server's tool. The run was started with `mcpdo tools/call --load`, which executes inside the mcpdo daemon, and he wonders whether interrupting his terminal will leave the daemon busy until the time is up.

It won't. Pressing Ctrl+C ends the run: no more calls start and the calls in flight are cancelled, so the connection is free at once for his corrected command.

The cost is the report. No summary is printed after Ctrl+C, since the caller has gone. If Dmitri wants latency and error figures from an mcpdo run, he should let it reach its end, and choose a shorter `--load-duration` for a trial. An MCP Inspector CLI run with `--load-workers` behaves differently, printing the merged summary after Ctrl+C.